A print shop's order-prep agent began resizing the wrong artwork, and the developer halted it. The shop runs a worker of its own next to the standard setup, and the developer wonders whether the resize command really died.

It depends on the worker. On a self-hosted Claude Managed Agents server, the release's sandbox images usually end running commands at once after a pause, or within about 30 seconds if the worker still responds. Other workers can run those commands to completion.

Queued work is a separate risk. For as long as the agent's status is `pausing`, any worker can start a queued command or file write, including one that the session history marks as interrupted. The history therefore doesn't settle the question. The developer stops the sandbox and then inspects the artwork files to see whether the last tool calls took effect.